**Worked example: matching a request to tools in the Zoho Projects plugin for Claude**

Suppose a team lead wants Claude to look over existing work in Zoho Projects, set up a new project and add tasks to it. The Zoho Projects plugin in the Claude marketplace, billed as "Zoho Projects MCP for Task & Project Automation", gives Claude control of Zoho Projects data and task operations through MCP (Model Context Protocol) tools. Each step of the request can be matched to a tool by its name.

1. **Look at the portals.** Only two tools concern portals: `getAllPortals` covers the full set, and `getPortalDetails` covers the details of a portal.
2. **Check existing projects.** The matching tools are `getAllProjects` and `getProjectDetails`.
3. **Start the new project.** That step belongs to `createProject`, and later edits belong to `updateProject`.
4. **Add the tasks.** New tasks come from `createTask`, and `updateTask` revises them.
5. **Review the result.** Tasks can be retrieved at project level with `getTasksByProject` or at portal level with `getTasksByPortal`, while `getTaskDetails` is the detail tool.

If the team lead abandons the project, `trashProject` is the relevant tool, and `restoreProject` is its counterpart. Those two bring the project group to six tools. The task group stops at five (three get tools, `createTask` and `updateTask`) and has no tool named for trashing a task.